Sending `compact-2026-09-04` is the prerequisite for keep-tail compaction, in which the Claude Messages API summarizes older turns and the application resends recent turns verbatim after the summary block. The feature is in beta and works only on select models. The compaction request and the request that continues from the block both carry the beta. In the Python SDK it goes in `betas`, with `older` holding the messages to summarize:

```python
client = anthropic.Anthropic()
summary = client.beta.messages.create(
    model="claude-opus-5-6",
    max_tokens=16000,
    betas=["compact-2026-09-04"],
    messages=older,
    compaction={"type": "summarize"},
)
```